To choose a Claude model for a genealogy app that reads long family archives, a developer built a scoring sheet that ranks candidates by how much text they take in and how much they write. Nearly every row ends in a tie.

The tie is accurate. The current Fable, Mythos, Opus and Sonnet models, along with Claude Haiku 5.5, all have a 1M-token context window and a 128K max output. Claude Haiku 4.5 is the one current model that differs, at 200K context and 64K output. Size therefore settles only whether `claude-haiku-4-5` is large enough. Access is a separate filter, since Mythos models are for verified organizations only.

Other criteria have to break the tie. The Models API reports feature support per model, shown with a Python SDK `client`:

```python
m = client.models.retrieve("claude-opus-4-8")
if caps := m.capabilities:
    caps.image_input.supported   # vision
```